The developer of a Ruby recipe-planning app already has AWS credentials and a region configured. He assumes that is enough to reach Claude through AWS, and he asks why the setup checklist wants one more identifier.

That identifier is the workspace ID. On Claude Platform on AWS, which is Anthropic-operated access to Claude with AWS authentication and billing, the workspace ID routes requests to your Claude workspace. It is required and has no default, so credentials and a region alone don't complete the configuration.

He can put it in the environment as `ANTHROPIC_AWS_WORKSPACE_ID` or pass it to the constructor. In Ruby, after `gem install anthropic aws-sdk-core`, both forms look like this:

```ruby
# Values passed directly
client = Anthropic::AWSClient.new(aws_region: "...", workspace_id: "...")

# Values read from AWS_REGION and ANTHROPIC_AWS_WORKSPACE_ID
client = Anthropic::AWSClient.new
```

The class name spells `AWS` in capitals, and `AwsClient` raises a `NameError`.